When the season ends at a ski resort, the lesson-matching chats should be frozen. Instructors want to look back at them next winter, yet nobody should be able to add a message. The developer has been hiding the text box in the interface, which leaves other scripts free to post.

Archiving enforces this in Claude Managed Agents (beta). Each chat is a session, and an archived session accepts no new events while its history is preserved. In the Python SDK:

```python
client.beta.sessions.archive(session.id)
```

The session's status becomes `terminated`. A `running` session cannot be archived, so send it a `user.interrupt` event by itself, wait for `idle`, and then archive. If a workflow run is open, the call might return a 400 error even at `idle`, or it might succeed and end the run.